**Q: My understanding is that once I OK one save in the portfolio-rebalance-review skill, it won't ask again in that conversation. True?**

True. The skill, part of Anthropic's Claude for Financial Advisors plugin, asks for agreement once per conversation, not once per save. After you agree, later saves to the analytics platform in that conversation go ahead without asking, including the proposed book saved in Step 4b, and Step 6's close still names each one. The single request comes as late as possible before the first save, once the saved-portfolio listing and the security search have returned. Claude puts it last in the message, after any other open questions, so that a bare "yes" plainly answers it, and then ends its turn to wait for your reply.